**Unlink under Linked customers on an app's Overview tab**

**Linked customers** is the list on an app's **Overview** tab in the Claude Console that shows who has linked to that app through Linked billing, a feature of the Claude Platform OAuth beta. Each customer's row has a menu, and **Unlink** in that menu ends the customer's connection to this app only. Connections that the same customer has to your other apps aren't affected. Once you unlink, new requests billed through that connection are refused until you exchange the code of a new approval.